Reading server logs at a wedding-venue group is guesswork when sign-in sources are labelled `a` and `b`. The developer is about to add a third identity provider, for freelance planners, to the self-hosted Claude Managed Agents server behind the event-planning assistant, and wants a better label this time.

That label is the `name` field, which every `auth.issuers` entry requires and which has no default. It does two jobs. The server uses it to label the issuer in log lines, and it records it as part of the creator of each resource.

```yaml
auth:
  issuers:
    - name: freelance-planners
      issuer_url: https://planners.example.com
      audiences: [venue-agents]
      roles:
        - group: planners
          role: user
```

With `freelance-planners`, both a log line and a resource's recorded creator show which provider the caller came through.